The hemoglobin exercise in AI Fluency for Scientists (beta) on Claude Academy includes a spot check after Claude joins UniProt variant notes with a Protein Data Bank structure. The learner finds the sickle cell variant and clicks it. The two datasets number their positions differently, so this variant is position 7 in the notes and position 6 in the structure. The point of the check is to see whether Claude noticed the difference.